In Claude Enterprise, the Docker Compose setup for MCP tunnels puts the tunnel on a Linux host, while the Helm setup puts it on a Kubernetes cluster. Neither route stops at deployment, because each one includes testing a tool call. The same two routes serve migrations: an organization replacing a research preview tunnel marked "This is a beta tunnel" follows one of them through the test tool call, next to the old install and under the name `mcp-tunnel-3`.